**Letting users type a short environment name**

Typing `p` instead of production is possible when a Claude Code slash command expands abbreviations itself. A deploy template in Anthropic's plugin-dev plugin declares `argument-hint: [env-shorthand]` and uses a `case "$1" in ... esac` statement to set the variable `ENV`. The mappings are `d|dev` to development, `s|stg` to staging and `p|prod` to production. Input that matches none of them reaches the catch-all branch and is kept as typed:

```markdown
  *) ENV="$1";;
```

In the command-development skill's advanced-workflows reference, this way of expanding shorthand is called Argument Transformation.